**An Owner is joining a call to help me clear `maximum of 2 non-archived certificates` from our Claude Enterprise MCP tunnel setup. What's the agenda?**

Work through three steps:

1. **Make room.** With the Owner, revoke an unused certificate.
2. **Continue the setup.** If you removed the install whose setup failed, add the cluster or the host again. Otherwise, run setup again.
3. **Confirm the fix.** Test the tunnel with a tool call.

Spend your care on the first step, and revoke only a certificate authority (CA) that nothing uses. Any install still using a revoked CA fails requests immediately, until an Owner adds the CA again or you replace it. On Helm, read the setup log with:

```bash
kubectl -n mcp-tunnel logs job/mcp-tunnel-setup
```